Librarians using a cataloguing helper see "Your turn, type a reply" whenever it stops, even when typing does nothing. The developer mapped one resting state to one prompt.

In Claude Managed Agents, a session (a stateful interaction with an agent) reports `idle` in several different circumstances:

- It is waiting for a `user.message` so that it can continue working.
- It is blocked until the client sends a `user.custom_tool_result` or a `user.tool_confirmation`.
- It is paused because the session's budget cap was reached.

The `stop_reason` attached to the idle state explains why the agent stopped. A value of `requires_action` means the session is waiting on the client, and `budget_reached` means it hit its budget. The helper should branch on `stop_reason` and show a reply box, an approval prompt or a spending notice accordingly, while its backend answers pending custom tool calls.